What users saw, what caused it, how bad it got and how to fix it each have a field in the structured findings file used to build postmortems in Anthropic's "Ship Your First Managed Agent" workshop. `title` is one line on what users saw, `root_cause` holds `ref` and `summary`, `impact` holds `metric`, `baseline`, `peak` and `unit`, and `fix` is the immediate remediation. `timeline` entries pair `time` with `event`. The remaining fields are `incident_id`, `service`, `evidence`, `ruled_out` and `caused_by_incident`. The template belongs to the `incident-triage-runbook` skill in anthropics/cwc-workshops.

```json
"impact": {"metric": "p99_latency_ms", "baseline": 65, "peak": 3640, "unit": "ms"}
```